**Claude Science across the research lifecycle**

Anthropic's Claude Science product guide states that Claude Science was built to handle a scientist's most analysis-heavy work and repetitive workstreams. The division of labor it describes has two sides. Claude Science takes on pipeline assembly, database wrangling and figure iteration, and the scientist's time goes to design decisions and to interpreting results.

The guide arranges its function and workflow use cases in three stages of the research lifecycle: "Discover and plan", "Analyze", and "Polish and publish". A fourth category, adjacent document and regulatory work, falls to other Claude surfaces, namely Cowork and Microsoft 365.

Of the middle stage, the guide says that "Analysis is where most of the toil lives." Claude Science runs end-to-end pipelines at this stage, and the guide names three features of them. Kernels persist, agents perform QC (quality control) on their own outputs, and branching allows alternative approaches to be pursued.

The last stage turns results into what the guide calls defensible outputs. It gives three kinds: figures with provenance, methods sections that match the code, and manuscripts edited in place.

Once results leave the lab, the guide says, Cowork and Microsoft 365 pick up the document load. It attaches a condition to that handoff, which is that qualified human review takes place before anything enters a regulated record.